ZDR, short for Zero Data Retention, is not available for multiagent orchestration in Claude Managed Agents (beta), the feature through which one agent coordinates others in a session. A single exception exists: self-hosted Managed Agents under Legacy ZDR. Managed Agents sessions are stateful resources, and a session's transcript continues to exist until you delete it.